**How to take an 8D through the redaction gate with the root-cause-capa skill**

These steps follow the instructions that the root-cause-capa skill, part of Anthropic's Claude for Manufacturing plugin, gives Claude for producing a customer-facing pack from an internal 8D, the plant's report on a problem and its corrective actions.

1. **Build a diff.** Claude is told to produce the redaction as a reviewable diff and not as filtered output. Every change appears side by side in a table with four columns: Location, Internal, Customer version and Why. A silent filter is forbidden, because an invisible redaction is one that nobody has checked, and the document is going to a customer under a contractual format.

2. **Log refused requests.** If someone asks for a recurrence to be taken out of the customer version, Claude is to refuse and add an entry to the diff: requested by, what, refused, why. A refusal left only in the chat cannot be seen by the quality owner who approves the diff or by an auditor reading it later. Where the pack is still blocked and no diff exists yet, Claude emits a "Pending redaction log" with the same entry straight away.

3. **Put the diff in front of the quality owner.** The diff is what gets approved, not the redacted document. A clean customer version reveals nothing about what was taken out, and the risk runs in two directions: something sensitive may be left in, or something the customer needed may be removed.

4. **Hand over a draft.** Nothing customer-facing leaves until the quality owner has reviewed and approved the diff, which the skill calls Chain 2's closing approval gate. The pack is produced in the customer's controlled template and handed to a person. The skill does not send it.